Preclinical study analysis in Claude follows three steps once a research platform such as Benchling is connected. Claude first retrieves data from multiple notebook entries and sources on the platform. It then synthesizes comparisons across the experiments, and finally it creates a polished report from what it found. The workflow takes over the tedious compilation that a researcher would otherwise do by hand, saving hours of work.